A freelancer working on a wedding seating planner pasted his API key straight into `index.ts` to get a Claude Managed Agents experiment running on his laptop. Now he deletes the string by hand before each commit and types it back afterwards.

The Anthropic TypeScript SDK makes that routine unnecessary. Constructed with no arguments, the client resolves credentials from the environment: `ANTHROPIC_API_KEY`, or `ANTHROPIC_AUTH_TOKEN`, or a profile created by `ant auth login`.

```typescript
import Anthropic from "@anthropic-ai/sdk";

const client = new Anthropic();
```

For local development this is the preferred form, and keys should not be hardcoded. He sets one of the two variables in his shell, or logs in with the `ant` CLI, and the source file carries no secret. The explicit form, `new Anthropic({ apiKey: "your-api-key" })`, also exists, but it is meant only for cases where a specific key must be injected.